**What value types can a plugin option have under `pluginConfigs` in Claude Code's settings, and is there a spot for values specific to one MCP server?**

The `pluginConfigs` value is an object whose keys are plugin IDs. Each ID maps to an object containing an `options` field, and inside `options` every option name maps to one of four kinds of value: a string, a number, a Boolean, or an array of strings.

```json
{
  "pluginConfigs": {
    "deployer@acme-tools": {
      "options": { "api_endpoint": "https://api.example.com" }
    }
  }
}
```

For server-specific values, the plugin's object can also carry an optional `mcpServers` field, which holds per-server user configuration values in the same shape. Claude Code honors the key in user or managed settings and ignores it in project and local settings.